`external_storage_not_available` is an HTTP 400 error in the Claude API's beta External Storage feature, which lets an organization register a bucket in its own cloud account. The error means External Storage isn't available for the Workspace in question, so only `internal` storage is accepted. The reason appears in the error's `message`. The details object, `BetaExternalStorageNotAvailableErrorDetails`, carries a single field:

```json
{"error_code": "external_storage_not_available"}
```